Claude Tag's read-only GitHub access is available on two plans, Team and Enterprise. Slack is the surface where it is used: people there ask Claude about a GitHub repository without Claude being allowed to change it. Setup belongs to admins, and Anthropic's changelog lists the feature under the department "IT and admins".